An account executive has kept one long thread going with Claude since last week to prepare for a client renewal. This morning an admin connected HubSpot, and a teammate's fresh thread in the same channel is already pulling deal data. In the executive's old thread, a vague question about "the latest on this deal" brings in nothing from the CRM.

This matches how the HubSpot connector for Claude Tag reaches threads. A new thread picks up the connector on its own. In a thread that already exists, the user has to ask Claude to use the service by name.

He can keep his thread and name HubSpot:

```text
@Claude use HubSpot to check the latest on this renewal deal
```

Starting a new thread also works, with no need to name the service first. In both cases the channel must be one where the connector is on.